# Questions From a New Product Manager

*I joined last week and don't understand the ongoing projects. What can help?*
Claude Tag, which brings Claude into Slack, can review channel history to explain what a team is working on. It also summarizes lengthy threads, drafts responses to messages and assembles conversations and shared documents ahead of a meeting. Slack context can travel the other way as well, into your conversations with Claude.

*A feature discussion in Slack has ended in a clear coding task. Must I write it up somewhere else first?*
You can hand it off from the thread. Tag Claude there, and it can start a session of Claude Code, the agentic coding tool, using the discussion around it as context. A bug report works the same way.

*I can't code, but I want to show engineers a working screen. Which tool fits?*
Claude Design. It produces a working UI prototype from a written brief, sketch or screenshot, with no code written by you. When the direction is unsettled, ask for several variations and compare them.

*How do I change the prototype afterwards?*
Three routes avoid markup entirely: edit on the canvas, leave a comment, or ask Claude for the change. Each lets you iterate on layout, copy or interactions.

*Will the prototype resemble our actual product?*
Claude Design can use your team's design system, so the handoff lines up with what engineering is going to build.

*Someone mentioned a technical concept in a channel and I was lost. Do I have to leave Slack to look it up?*
No. Claude Tag gives quick answers on technical concepts, industry trends and company information during the conversation.